Sealed Safety Data bound for a customer-owned bucket is encrypted first by Anthropic and then by your storage service. Anthropic applies the customer-managed key (CMEK) attached to the Claude Platform workspace before it writes the content. The storage service then encrypts the stored object again, using the bucket's key. Once the CMEK stops working, Anthropic can't decrypt that stored content, and the state of the bucket's key doesn't change this.